**Cancel and resume are both messages**

A localization service translates a game's dialogue files in bulk. Producers want two controls after they halt a job: one to abandon it and one to carry on.

With dynamic workflows in Claude Managed Agents (beta), the bulk job is a workflow run, a program that the agent wrote and the server executes in the background. Both controls are plain requests to the agent. To abandon the job, send a `user.message` asking the agent to stop its runs. A stopped run ends with `result` `{"type": "stopped"}`. In Python:

```python
client.beta.sessions.events.send(
    session_id,
    events=[
        {
            "type": "user.message",
            "content": [{"type": "text", "text": "Stop your workflow runs."}],
        },
    ],
)
```

To carry on, send the same kind of event with text asking the agent to continue its runs. Skipping this step after a `user.interrupt` can leave the job stalled, because the runs might be waiting for that message.